A deprovisioned person's connector access can linger on an old token, and shorter access token lifetimes make it expire fast. According to Anthropic, Claude admins can shorten those lifetimes without impacting productivity when access is checked with the identity provider, because that check is frictionless. This applies to MCP (Model Context Protocol) connectors provisioned under enterprise-managed authorization.